RAG, retrieval augmented generation, extends a language model past its training data by supplying external information retrieved at runtime. The model leans less on memorization, its factual accuracy improves, and its responses are better grounded in evidence. Tasks that call for up-to-date information, domain-specific knowledge or explicit citation of sources benefit in particular. One condition applies, with Claude or any other model: results depend on the quality and relevance of the external knowledge base and of what gets retrieved from it.